# Connectors, Plugins and Product Surfaces in a Legal Rollout of Claude

According to Anthropic's guide "Claude for the legal industry," most successful rollouts in legal organizations lay a foundation, then pilot with a focused practice group, then scale to the rest of the department or firm. Anthropic's recommended Claude Cowork adoption playbook maps out those three phases. The tools that lawyers use arrive in stages within this sequence.

Connectors, which link Claude to the systems where legal work is kept, belong to the foundation. The usual starting set is the Microsoft 365 connector, covering Outlook, Teams, SharePoint and OneDrive, together with one or two systems the pilot team relies on most. Matter files commonly come from iManage or NetDocuments, research from Thomson Reuters, and contracts from Ironclad or DocuSign. Firms have two routes: installing them a la carte as MCP (Model Context Protocol) connectors, or accessing them inside one of Anthropic's legal plugins.

During the pilot, the guide says, Claude's product surfaces come online in a specific order in most cases. Skills and plugins lead, being low-risk and high-reuse. Next come the Microsoft 365 add-ins, which extend what the team has built into Word, Excel, PowerPoint and Outlook. Claude Cowork, a desktop application, tends to enter at the back end of the pilot, when the team is ready to go from single-document work to matter-level work spanning files and apps.

Pre-configured plugins also shape a lawyer's first experience of Cowork. The guide contrasts a lawyer who opens it with no idea of what to do or what result is wanted, and is unlikely to open it again, with one who types `/nda-triage`, gets a clean redline in ninety seconds and is more likely to return.